Before sharing a Claude Code mod with her team, Amara asks what happens when colleagues keep three terminals open on one machine. A mod is a plugin whose code can draw interface in Claude Code, and hers saves both a set of per-task flags and one shared total. She wants to know how to keep one window from erasing another's saved changes.

Local sessions running the mod share one `$.store`, and a `get` followed by a `set` isn't atomic. Two techniques make a lost write less likely. The first gives each item its own key, since `$.store.set` changes only that key; this suits her flags. The second calls `$.store.get` again in the callback just before writing, instead of trusting a copy from `session.start`; this suits her total. Re-reading only lowers the risk, because another session's write that arrives between the `get` and the `set` is lost.